**YAML frontmatter in a Claude skill**

YAML frontmatter is the block between `---` lines at the top of a skill's SKILL.md file. Anthropic's "The Complete Guide to Building Skills for Claude" calls it "the most important part" because it is how Claude decides whether to load the skill. Two fields are required, `name` and `description`. The `name` must be kebab-case only, with no spaces or capitals, and should match the folder name.

```yaml
---
name: your-skill-name
description: What it does. Use when user asks to [specific phrases].
---
```